**Q: A ticket landed on me that says "set the trace content mode to content" for our Go service that uses Claude. I have no idea what line of code that translates to. Help?**

It translates to one option on the Anthropic Go SDK client. The content mode of the SDK's OpenTelemetry traces is selected with `option.WithOpenTelemetryTracesContentMode`, which takes a constant, and the constant matching your ticket is `option.OpenTelemetryContentModeContent`. The option is given to `anthropic.NewClient`:

```go
client := anthropic.NewClient(
    option.WithTracerProvider(provider),
    option.WithOpenTelemetryTracesContentMode(option.OpenTelemetryContentModeContent),
)
```

Find the place where your service constructs its Anthropic client and add the content mode line there. The `option.WithTracerProvider(provider)` line in this example is a separate setting that hands the client your OpenTelemetry tracer provider.